**I started a conversation in a Claude Desktop SSH session, and now I'm in a terminal on the remote machine. Can I pick it up with `claude --resume`? I can't tell if the original process is still alive.**

Don't run plain `claude --resume` for that conversation while its Claude Code process is still running, because both processes then write to the same conversation. Since you aren't sure, add the `--fork-session` flag, which continues in a copy of the conversation:

```bash
claude --resume --fork-session
```

The flag separates the conversations only. If the original process is alive, both processes still work on the same files on that machine. You can also continue a stopped task from Claude Desktop by opening its session and selecting **Try again** or sending a message.